**Q: Seametric Mobile Analytics for Claude: is it only ad spend, or app metrics too?**

It covers app metrics as well. The Claude marketplace listing for the Seametric Mobile Analytics plugin names four app-side data sources that you can ask Claude about, each paired with a kind of figure. Firebase/GA4 is listed for users and revenue, AdMob for ad earnings, RevenueCat for subscriptions, and Google Play for crash rates. A developer of a mobile app or game could therefore ask about user numbers, income from ads shown in the app, subscriptions or crashes through the same plugin. Ad spend is covered in addition to these four. The listing says that the plugin is read-only and that Seametric never changes apps or store listings.